**I've written a few of these command files myself, and I assume the notebook-review command in anthropics/claude-cookbooks just allows Bash across the board so it can use the gh CLI. Is that how it's set up?**

No, its Bash entries are scoped to four command patterns. The `allowed-tools` field in the frontmatter (the settings block at the top of `.claude/commands/notebook-review.md`) lists the permitted tools:

```
allowed-tools: Bash(gh pr comment:*),Bash(gh pr diff:*),Bash(gh pr view:*),Bash(echo:*),Read,Glob,Grep,WebFetch
```

Three of the Bash patterns are pull request commands, `gh pr comment`, `gh pr diff` and `gh pr view`, and the fourth is `echo`. Four tools other than Bash complete the list of eight entries: `Read`, `Glob`, `Grep` and `WebFetch`.